Blocking every MCP server that users add to Claude Code takes only an allowlist that ends up empty after merging across settings files. Leaving the allowlist out entirely, which is the default, is not equivalent, since blocking then falls to `deniedMcpServers` and the other MCP restrictions. The setting for which unset and empty mean such different things is `allowedMcpServers`.